"This computer's ssh refuses a backslash or dollar sign in user names" is a Claude Desktop card for SSH remote sessions on macOS or Linux devices. The app couldn't pass a user name such as `DOMAIN\user` to the OpenSSH client. Select **View details** and match the last line:

- `needs the Include line in this file to use a full path`: in the file that the line names, write the `Include` path in full, starting with `/`.
- `couldn't find which system ssh_config this ssh reads` or `couldn't write that file`: have the user try again.